`organization_role` set to `admin` marks the kind of service account that unattended jobs act through when calling Anthropic's Admin API. A federation rule, part of workload identity federation, targets that account and carries `oauth_scope: org:admin`. This pairing takes the place of an interactive login for CI and other automated workloads, which should not log in interactively. A human has to create this particular rule in the Claude Console.